`I can't watch the branch with git alone` and `I can't watch this branch:` are messages from Claude Code's `/ship` and `/steward` commands. A watch is Claude's ongoing work on a pull request from your session. The messages mean that none of the checkout's remotes is on a GitHub host that the GitHub CLI, `gh`, is signed in to. For GitHub Enterprise, run `gh auth login --hostname HOST` in your shell, then run the command again. On another host, the message or the lines above it say what to fix, such as pushing the branch first.